**Q: Can my script push the renewed cert and key to all added Docker Compose hosts in parallel and exit? Claude Enterprise MCP tunnel.**

Two changes are needed. Update one added host at a time, and don't stop at the copy. After each renewal or new certificate authority (CA), each added host goes through this sequence:

1. Copy `data/tls.crt` and `data/tls.key` from the first host.
2. Give both files owner `65532` and mode `0600`, and delete any transfer copy.
3. Create both containers again.

The third step is what loads the new files. A running proxy doesn't see a file that `mv` or `install` replaced, so a script that exits after the copy leaves the new certificate unused on that host.